A bookkeeper at a small retailer is reconciling the month's spending and needs to see what the shop has had printed. Later a colleague asks her about the details of one particular purchase.

Both questions can go to Claude if the Print.com connector for Claude is added. The connector, published by Print.com BV and listed on the Claude marketplace, includes a feature for managing orders: users can ask about order details and about their order history at Print.com. The bookkeeper asks in plain language for the shop's Print.com order history or the details of a given order, and she gets the information without leaving Claude. The connector's tools include `get_orders`.